**Options when Claude Code reaches plan limits**

Claude Code on an individual Pro, Max, or Ultra plan leaves three options open to every subscriber who reaches a usage limit. They can enable usage credits, which let them keep using Claude on their plan past the limit; switch to a Claude Console account and purchase API usage credits for intensive coding sprints; or wait until the limits reset. Upgrading is a further option on two plans. Pro users who consistently hit limits and need more capacity for larger repositories can consider Max, and Max users who consistently hit limits can consider Ultra.